A backend engineer notices that her agent handles side tasks one after another, and the details of each pile up in its working memory. She asks how others split the work. In Bolt, the StackBlitz app builder, the design system agent uses custom sub-agents in the Claude Agent SDK to handle parallel tasks while the main agent's context stays clean. Dominic Elm, Founding Engineer at StackBlitz, named two benefits. The first is time: "It helps with overall speed because you can parallelize things." The second concerns context: "Also, what the sub-agent does isn't polluting the main context window." Both apply to an agent whose research phase covers many sources and averages around 53 minutes.